Tomás, a freelance developer, is building a signup flow for a client. He would like his AI assistant to try out the welcome message first, then send the real one, and keep the message layouts organized. He asks whether a single add-on can cover all three jobs.

The Mailtrap plugin in the Claude marketplace does. It is an MCP (Model Context Protocol) server that gives AI assistants three abilities. An assistant can send emails via Mailtrap's delivery API, test emails using Mailtrap's sandbox environment, and manage email templates by creating, updating, deleting and listing them.

For Tomás, the jobs map onto those abilities in order: the trial run goes through the sandbox, the real welcome message goes through the delivery API, and the layouts are kept as templates. He adds the plugin with "Add to Claude" on its listing.